**Our scanner has piled up findings and lots of them look like duplicates. Does the Level 2 Claude security workshop show how to work through a pile like that?**

Yes, one exercise in Anthropic's "Claude for Security Leaders, Level 2" workshop is about burning down a backlog. Attendees take a realistic scanner backlog and go through four steps. They check the backlog against the code, group repeated findings by root cause, rank what matters using their threat model, and assign owners. The grouping step is the one that addresses repeats. The exercise uses the workshop's practice app, in a guided browser simulation of the Claude Security plugin (beta).